**From type hints to a tool schema Claude can use**

Dozens of lines of hand-written JSON schema can shrink to a short Python function signature. A type hint supplies a parameter's type, and a pydantic `Field` supplies its description, as in this parameter from code written for version 1 of the MCP Python SDK:

```python
doc_id: str = Field(description="Id of the document to read")
```

Together, the hint and the description are converted automatically into the proper schema for an MCP tool, which Claude can then understand and use. The piece that does this is the `@mcp.tool` decorator of the MCP Python SDK, placed above the function.